**Are search result blocks compatible with zero data retention?**

*Quick check: does sending `search_result` blocks to Claude fall outside ZDR?*

The search results feature is eligible for zero data retention (ZDR). This is the feature in which you pass your own content to Claude as `search_result` blocks, each with a source, a title and text, so that Claude can cite it in a RAG application.

One condition is attached: restrictions apply to Covered Models. Search results being available on every Claude model therefore doesn't mean that ZDR terms are identical for every model, so check whether the model you call is a Covered Model. The endpoint that the eligibility applies to is `/v1/messages` with a `search_results` source.